**Does turning on thinking change data handling eligibility?**

*Curious how Anthropic classifies adaptive thinking. I'd guess a reasoning feature falls outside zero data retention and HIPAA readiness, but I haven't checked.*

That guess is mistaken. Adaptive thinking, in which Claude decides per request whether to think and for how long, is eligible for both:

- **Zero data retention (ZDR):** eligible, with restrictions that apply to Covered Models
- **HIPAA readiness:** eligible

The applicable endpoint is `/v1/messages`. Two limits are worth keeping in mind. Adaptive thinking is available on select models, not on every Claude model, and the list differs by platform. The ZDR status also isn't unconditional, so check whether the model you use is one of the Covered Models.